An accepted risk is not guaranteed to outlast a text change made by Anthropic. The risk was accepted on a security control's current value, and once Anthropic words that value differently, the acceptance is no longer in effect, even though the organization did nothing. In responses from the Compliance API's Security posture endpoint, `GET /v1/compliance/organizations/{organization_id}/security_posture`, the value appears in each control's `current_value` field.